**Why a work account can't connect Microsoft 365 to Claude yet**

When a person with a work or school account is unable to connect, check two prerequisites of the Microsoft 365 connector. Tenant consent is needed whatever the Claude plan: a Microsoft Entra Global Administrator has to authorize the integration once. The other prerequisite exists only on Team and Enterprise plans, where an owner of the Claude organization must also turn the connector on. Write tools are a third, optional step and aren't required for connecting.